While browsing the Claude marketplace for something to help with his cycling club's YouTube channel, Dmitri notices a small label on one listing and wonders what it tells him about the people behind it.

The listing is for Windsor.ai for YouTube & Video, a read-only plugin that brings YouTube channel analytics into Claude. It is made by Windsor.ai, and its developer tier is shown as "Verified". The marketplace explains the tier in one sentence: "Verified plugins come from developers whose identity Anthropic has verified." For Dmitri, the label answers a question about who the developer is. Anthropic has verified the identity of the developer behind this plugin. The listing also carries a "Learn more" pointer next to the tier, and an "Add to Claude" link for adding the plugin.